A coworking operator's TypeScript back office lists security sign-offs for its Claude Enterprise organization, and every empty note cell gets the same dash. The developer wants the cell to explain why it is empty.

The Compliance API Security posture response (`GET /v1/compliance/organizations/{organization_id}/security_posture`) includes `comments_status`, which tells a client how to read a `null` `comment` on an attestation. Its schema defines `not_permitted`, `requires_organization_key`, `available`, `not_enabled` and `unavailable`. The list can grow, so the switch needs a default branch that treats an unknown value as `unavailable`.

```typescript
function emptyNoteLabel(commentsStatus: string): string {
  switch (commentsStatus) {
    case "available": return "No comment, or saved moments ago";
    case "not_permitted": return "Key lacks the scope";
    case "requires_organization_key": return "Key not created in this organization";
    case "not_enabled": return "Comments not returned";
    default: return "Comments could not be read"; // unavailable or unknown
  }
}
```

The endpoint returns no comments, so expect `not_enabled` or `not_permitted` in its responses.